Dmitri supports factory equipment remotely. His wish list for a web video tool includes drawing annotations, steering the camera at the far end, applying a custom effect and calling in a technician by phone. He expects four separate objects.

In the Zoom Video SDK for Web, all four groups sit on `Stream`, from `client.getMediaStream()`, as the Zoom plugin's navigation guide shows:

- The annotation functions are `startAnnotation`, `stopAnnotation`, `getAnnotationController` and `canDoAnnotation`.
- The processor functions, for custom effects, are `createProcessor(params)`, `addProcessor`, `removeProcessor`, `isSupportVideoProcessor`, `isSupportAudioProcessor` and `isSupportShareProcessor`.
- PTZ camera control uses `controlCamera(option)`, plus `requestFarEndCameraControl`, `approveFarEndCameraControl` and `declineFarEndCameraControl`, which each take a `userId`.
- The phone functions are `inviteByPhone(country, phone, name)`, `cancelInviteByPhone`, `hangup()` and `isSupportPhoneFeature()`.

```js
const stream = client.getMediaStream();
stream.requestFarEndCameraControl(userId);
if (stream.isSupportPhoneFeature()) {
  stream.inviteByPhone(country, phone, name);
}
```